**Telling a tool request from a final answer**

A hand-written loop around the Claude API must know after every response whether to run a function or to stop. If Claude is waiting on a tool, the code executes it, returns the output as a `tool_result` block in a user message, and calls the API again. Otherwise the loop prints the text and exits. The signal that a tool must run is the value `"tool_use"` in the response's `stop_reason` field, checked inside the loop like this in TypeScript:

```typescript
if (response.stop_reason !== "tool_use") {
  for (const block of response.content) {
    if (block.type === "text") console.log(block.text);
  }
  break;
}
```